A few hours can pass before a request is counted in a customer's usage, and the numbers update only about once per hour. A developer testing Claude Platform OAuth linked billing (beta) may therefore send traffic for a customer and see no immediate change. This lag applies to **Requests**, **Tokens** and **Your spend** on the Claude Console's User profiles page.